Inference hooks connect to an AI security server over IPv4. The feature, offered to Claude Enterprise organizations only, has Anthropic call that server for allow or deny verdicts, and the endpoint's host must have an IPv4 address. A host may have IPv6 addresses as well, but Anthropic still uses the IPv4 one. Two kinds of URL are refused: one whose host is `localhost`, and one whose host is an IPv6 address.